**Allowing files to move to or from connected services on Claude Team and Enterprise plans**

Members of a Claude Team or Enterprise organization can't upload files to a connected service, or download files from one, until someone with the Owner or Primary Owner role allows it. Each direction has its own toggle, so an organization might enable "File downloads from connectors" while leaving "File uploads to connectors" off. Both toggles sit under File transfers, a beta capability of Claude's connectors (the links between Claude and outside apps) that starts switched off on these plans.